**Briefing: hypothesis-generating work in the clinical-trial-protocol skill**

Step 4 (Clinical Protocol Operations and Statistics) of the clinical-trial-protocol skill, part of Anthropic's life-sciences repository, orders the later subsections of Section 9.4, Statistical Analyses, as follows: safety analyses (9.4.4), baseline descriptive statistics (9.4.5), planned interim analyses (9.4.6), sub-group analyses (9.4.7), tabulation of individual participant data (9.4.8), exploratory analyses (9.4.9) and missing data handling (9.4.10). Two of these, 9.4.7 and 9.4.9, generate hypotheses rather than confirm them.

Subsection 9.4.7 checks whether the treatment effect is consistent across groups named in advance: age (<65 vs ≥65 years), sex, race/ethnicity, baseline disease severity, and disease-specific groups such as biomarker status, disease stage or prior treatment. No adjustment is made for multiplicity, meaning the testing of many subgroups, so false positives are possible and cautious interpretation is required. Results carry an exploratory label, acknowledge their limitations and are reported in the exploratory analyses section. When the p-value for the treatment × subgroup interaction is below 0.10, the difference is described and marked as exploratory.

Subsection 9.4.9 informs future studies and is neither powered nor adjusted for multiplicity, so the same caution about false positives applies. It includes six kinds of analysis:

- exploratory endpoints;
- correlations between biomarkers and efficacy endpoints, using Pearson or Spearman correlation and scatter plots;
- post-hoc subgroup analyses, covering groups that were not pre-specified and clearly labeled as post-hoc;
- responder analyses;
- dose-response analyses, if the trial has multiple dose levels;
- longitudinal analyses, such as mixed models for repeated measures and growth curve analyses.